Anthropic's directory, the catalog of plugins and connectors that users browse on claude.ai and in Cowork, sets account requirements for authors who submit a Claude Code plugin. The author needs a paid claude.ai plan. On Team and Enterprise plans there is a second condition: the person submitting must also have a role that can submit, such as Owner.